**How does the issue-review command in Anthropic's cookbooks repo sort incoming issues?**

The review-issue command (`.claude/commands/review-issue.md` in anthropics/claude-cookbooks) has Claude pick one of six types based on the issue's content:

1. **Spam/Noise** covers gibberish, test posts, off-topic content or malicious intent.
2. **Bug Report** covers reports of broken code, links or incorrect information in cookbooks.
3. **Cookbook Proposal** covers proposals for new content or significant additions.
4. **Question** covers issues asking about usage or API behavior, or seeking clarification.
5. **Community Resource** covers shares of an external project or resource, which get redirected to Discord.
6. **Duplicate** covers issues that already exist or have been addressed.

The chosen type determines which guidelines Claude follows when drafting the reply.